# Design note: pairing feature rollout with governance in Claude Enterprise

**Context.** The Claude Enterprise plan provides single sign-on (SSO), SCIM provisioning (automatic user sync from an identity provider), audit logs, custom retention and dedicated support. As usage grows, an organization has to decide how quickly to expose advanced capabilities and which governance choices to reopen.

**Decision 1: release features in stages.** Anthropic advises a gradual introduction, because it lets teams build confidence without feeling overwhelmed. The suggested path starts with Projects, Artifacts and Connectors as core features. Enterprise Search and Research follow as intelligence features. Claude Code and Skills come third, as integrations. Automation is last and covers scheduled tasks and custom connectors. This order is offered as a natural progression and is not a product requirement.

**Decision 2: control connectors through an allowlist.** Connectors appear at the first stage and custom connectors at the last. Administrators maintain a list of approved connectors and extensions. A request for a new one goes through the standard IT governance process that the organization already uses.

**Decision 3: revisit governance as usage grows.** Three items call for review:

- data retention policies
- audit log cadences
- project visibility defaults

Two of these correspond directly to plan features, namely custom retention and audit logs.

**Decision 4: manage consumption.** Administrators configure usage guardrails so that consumption stays managed while the user base expands.